**I've declared `computer_toolset_20260801` for Claude Opus 5.6. Is the migration finished, or does the code that executes actions change too?**

Your agent loop, the code that performs actions and returns results, also changes. Claude Opus 5.6 can send several actions at once with this computer use toolset, so process every `tool_use` block in a turn and don't stop after the first.

The action now comes from each block's `name` (`Name` in C# and Go), so stop reading `input.action`. When you build a result, copy the block's `toolset_name` onto the result that matches it. That field is `toolsetName` in Java and PHP and `ToolsetName` in C# and Go. Migrating from `computer_20251124` involves further changes beyond these three.